**Can we have Claude automatically review our GitHub pull requests and monitor our repos? We're a Claude Enterprise org with the HIPAA configuration on.**

Not with Anthropic's two features for those jobs. Claude Code Review, which reviews GitHub pull requests, and Claude Security, the managed service that monitors repositories, are both unavailable for as long as the HIPAA configuration is applied. That configuration is the organization setting that brings Claude Code (local mode) and Cowork (local mode) under your Business Associate Agreement (BAA) with Anthropic. "Not available" means each feature is off and no organization setting enables it, so an Owner can't switch on either one as an exception. Both belong to the group of cloud and remote features, none of which work under the configuration.